A consultant is preparing a slide for a hospital's leadership and has been asked a simple question: what jobs does Anthropic's healthcare package actually cover, and how many are there?

The Claude for Healthcare plugin, in the GitHub repository anthropics/healthcare, contains ten skills, meaning procedures that Claude reads. By name, they are:

- clinical-note-extract
- clinical-trial-protocol
- contracts
- doc-extract
- fhir
- fhir-developer
- fraud-detection
- icd10-cm
- prior-auth
- procedure-coding

The list spans extraction from notes and documents, trial protocols, contract questions, FHIR data access and development, claims screening, medical coding and prior authorization review. All ten come in the single `healthcare` plugin, and its README says that skills load only when relevant.